Your identity provider may have to supply a new address before you upgrade self-hosted Claude Managed Agents from 0.16.0 or earlier. That happens when `issuer_url` contains an `@` following the host, a form that prevents the server from starting. The same character is equally fatal in three other settings, which you can correct yourself. In a credential profile's `base_url`, the AWS endpoint, or `ANTHROPIC_BASE_URL` on the server, replace it with `%40`.